Twenty results per page is the default when the Claude API lists a service account's workspace memberships. A caller who wants smaller or larger pages can choose any size from 1 to 100 through the optional `limit` query parameter of the beta List Workspaces For Service Account endpoint (`GET /v1/organizations/service_accounts/{service_account_id}/workspaces`). One exception exists at the low end: a size of 1 can yield two entries on the first page, the implicit default-workspace membership plus one explicit membership.